**Tried Claude Code once, it hallucinated. Model's just not good enough, right?**

Usually the cause is missing context and not the model. According to the Claude Code champion kit, three things typically resolve it. @-mention the relevant files, using references such as `@file` or `@directory/`. Run `/init`, which generates a `CLAUDE.md` file where you can record your repository's conventions and test commands. Provide the actual error output. To test this, re-run your original prompt in Claude Code with the proper @-mentioned context and see how the result changes.